A 92% user agree rate and a 96% security researcher agree rate are the figures attached to one AI labeling task: marking security findings as safe to ignore. One in five findings, 20%, receives that label with confidence. The numbers come from Anthropic's case study of Semgrep, a code security company that uses Claude in Amazon Bedrock and, by the same account, handles thousands of customer security findings daily.